**Four OpenTelemetry packages for a TypeScript app that calls Claude**

In TypeScript, an application new to OpenTelemetry needs four `@opentelemetry` packages before it can print spans for Claude calls to the console: `api`, `sdk-trace`, `context-async-hooks` and `core`. They are unnecessary where the OpenTelemetry SDK is already in use. Either way, the spans are emitted by the Anthropic TypeScript SDK, `@anthropic-ai/sdk`, which should be at its latest version.

```bash
npm install @anthropic-ai/sdk@latest
npm install @opentelemetry/api @opentelemetry/sdk-trace @opentelemetry/context-async-hooks @opentelemetry/core
```